Long shifts leave a hospital nurse with no energy to study charts of his spending, although he wants his money managed well. Rocket Money built its Claude-based financial agent Rowan with people like him in mind. The company's app already served millions of users, but its value depended on people doing the work themselves, and a large share of those who want to manage money well lack the time, aptitude or interest to sit in an app. Aaron Dignan, VP of Product & AI, said the most successful people have a financial expert on their team, and asked, "What would it mean to put that in everyone's pocket?" Chase Adams, VP of AI Engineering, said, "I don't want to make anyone open a dashboard or read a graph."